**What is Metal in the Claude marketplace? I saw the name and have no idea what it does.**

Metal is listed in the Claude marketplace on claude.com with the tagline "Access your deal intelligence." Its purpose is to let you search your own firm's records from Claude. The listing names seven kinds of records that can be searched: companies, deals, documents, people, activities, lists and workflows.

In practice, someone at a firm that uses Metal could ask Claude to look up a company or a deal in the firm's Metal records. The marketplace page has an "Add to Claude" button, and it enumerates the tools that Metal provides, such as `search_companies`, `search_deals`, `search_documents` and `search_people`.